**How do I detect edits to a Safety Notice? I can't find `updated_at` on it.**

There are no edits to detect. Safety Notices, the messages Anthropic sends about your Safety Cases or your organization, never change. They have no `updated_at` and no `order_by` in Claude Platform's Safety Cases API (beta, part of the Compliance API).

Poll `GET /v1/compliance/review/notices` with `created_at[gte]` and `order=asc`, and store the largest `created_at` you have read as the next run's starting point. Read every page, as with Safety Cases: send `next_page` as `page` until it comes back `null`. Results can repeat, so match Safety Notices by `id` before treating one as new.